**Unended async tool calls on the Claude API**

An unended async tool call is one whose latest result still says `running`. The Claude API permits this, as it never requires a call to end. Trouble appears when an application halts a conversation, for instance on user cancellation or process shutdown, and sends it again later: Claude might wait for a result that will never come. The fix is a `failed` result, unless the application can still supply the call's real outcome.